One session per setting is the rule for a fair test of how hard a Claude model should work. A developer comparing `low`, `medium` and `high` on Claude Opus 5.5 would open three sessions and hold each at a single level from start to finish. The reason is prompt caching on the Claude Platform: the cache is invalidated when the top-level effort setting changes mid-session, and the resulting measurements no longer compare the levels cleanly.